Wedding planners using a seating-chart app wait while Claude Opus 5.6 works through family feuds, table sizes, and dietary notes. The developer tried to build a status line by cutting the first sentence out of the thinking summary, but with `display: "summarized"`, Claude Opus 5.6 returns each summary only after the reasoning ends, too late to show progress.

Thinking titles fit this job. With `display: "titles"`, Claude Opus 5.6 can stream short titles that say what it is working on, and the app can put each one in its status line.

Two conditions apply. Thinking titles are in beta on Claude 4 and later models. They also take the place of the thinking summary, so the developer chooses one or the other: a request that asks for titles doesn't get the summary as well.